# Worked example: recreating a Claude Code CLI launch in Claude Desktop

A developer on a Max plan normally starts the Claude Code CLI with `--model sonnet`, `--agent`, `--add-dir`, `--permission-mode`, and `--verbose`. She wants an equivalent local session in the Code tab of Claude Desktop.

1. **Agent.** In a new local session, she types `@` and selects a user-level subagent. The whole session then runs with that subagent's system prompt and tool restrictions, which replaces `--agent`.
2. **Model.** She uses the model picker in the row under the prompt box. It stands in for both `--model` and the `ANTHROPIC_MODEL` environment variable. The subagent session runs on the model selected here, and she can change the model mid-session from the same picker.
3. **Extra directory.** She adds a second folder to the session, the replacement for `--add-dir` in local and SSH sessions. In a cloud session she would select several repositories instead.
4. **Permissions.** The mode selector does the job of `--permission-mode`.
5. **Output detail.** Verbose view mode matches `--verbose`.

She sometimes uses `--dangerously-skip-permissions` in the terminal. Its Desktop counterpart is Bypass permissions mode. Pro, Max, and Ultra plans enable it with "Allow bypass permissions mode" in **Settings > Code** or **Settings > Claude Code**, so she can turn it on herself. For a colleague on a Team or Enterprise plan, organization policy controls it.

To return to this work the next day, she clicks the session in the sidebar. That click, or typing `/resume` to pick up a session started from the CLI, covers `--resume` and `--continue`.